The BambooHR connection in the Claude marketplace gives Claude access to employee information held in BambooHR. According to the listing, Claude can then tell a user who reports to whom and can pull an employee's job history. These lookups, like every request through the connection, run as the BambooHR user who connected and stay within that account's access.